Whether an Anthropic plugin marketplace accepts uploads depends on how it gets its Plugins. One synchronized from a Git repository that its owner connected is marked `github`, `gitlab` or `public_git` and cannot receive uploads, while one filled by uploading is marked `manual`. Anthropic's own catalog carries the mark `directory`, and this API leaves that catalog unlisted. The Anthropic Terraform provider returns the mark in the read-only `source` attribute of its `anthropic_beta_plugin_marketplace` data source.

```hcl
data "anthropic_beta_plugin_marketplace" "team" {
  marketplace_id = "marketplace_..."
}

output "kind" {
  value = data.anthropic_beta_plugin_marketplace.team.source
}
```